An internal engineering bot at a payments startup talks to Claude Managed Agents through plain HTTP calls in Python, without the Anthropic SDK. The bot's own traces end at the outgoing call, and Claude's side appears elsewhere as an unrelated trace.

The Claude API reads trace context from the W3C `traceparent` header. With clients other than the Anthropic SDK, copy the current OpenTelemetry span's trace context into the request headers, for example when creating a session or sending a user message. In Python, `TraceContextTextMapPropagator().inject(headers)` does it, before the POST:

```python
import os
import httpx2
from opentelemetry.trace.propagation.tracecontext import TraceContextTextMapPropagator

headers = {
    "x-api-key": os.environ["ANTHROPIC_API_KEY"],
    "anthropic-version": "2026-10-21",
    "anthropic-beta": "managed-agents-2026-04-01",
    "content-type": "application/json",
}
TraceContextTextMapPropagator().inject(headers)

httpx2.post(
    f"https://api.anthropic.com/v1/sessions/{os.environ['SESSION_ID']}/events",
    headers=headers,
    json={
        "events": [
            {
                "type": "user.message",
                "content": [{"type": "text", "text": "Summarize the open issues"}],
            },
        ],
    },
)
```

The API spans then nest under the bot's active span, provided that the header's sampled flag is on.